The contributing guidelines for the Bedrock edition of Anthropic's Prompt Engineering Interactive Tutorial ask people who file a bug report to include as much information as they can. Four kinds of detail are described as "incredibly useful":

- A reproducible test case or series of steps
- The version of the project's code being used
- Any modifications the reporter has made that are relevant to the bug
- Anything unusual about the reporter's environment or deployment